Four details describe a Google Cloud bucket when you register it through the Admin API for Enterprise Frontier Safeguards (beta) customer-owned storage: the provider, the project, the bucket's name and its location. The project is given by number in a string, like `"123456789012"`, because Anthropic rejects project IDs. The location is a single region that the Claude Console's **Connect storage** dialog lists, which excludes dual-regions and multi-regions. These values go into `provider_config` as `type` (`gcp`), `project_number`, `bucket_name` and `region`.